Regions, products and action items vary in number from one report to the next, yet each should keep the same tags. A prompt to Claude can show one sample element with dummy values and put `...` after it to signal more of the same:

```text
<regional_performance>
    <region>
        <name>Region Name</name>
        <revenue>$0.00</revenue>
        <growth>0.0%</growth>
    </region>
    ...
</regional_performance>
```

This excerpt belongs to a full layout introduced by "Structure the report like this:", which also holds lines like `<metric name="total_revenue">$0.00</metric>`. Claude fills the layout in. The pattern is an XML template with placeholder values, used for consistent output on Claude Platform.